An advisor who wants a portfolio examined from performance through drift, analytics, model mapping and rebalance prep to a final rebalance rationale memo can run that sequence as one workflow in Claude Cowork. The same workflow compares the current portfolio against a proposed one on request. It is the `portfolio-rebalance-review` skill, part of Anthropic's Claude for Financial Advisors plugin, which reaches live data in the firm's tools by way of third-party connectors. Anthropic describes the plugin as a reference implementation, offered AS IS and without active maintenance.